**Q: I've been poking at the merchant agent in the commerce-agents repo. Which class handles the tool calls, how is it extended, and how do I run the tests?**

The class is `MerchantToolExecutor`, in `executor.py` of the `merchant_agent` package in Anthropic's anthropics/commerce-agents. It has one handler per tool over the shared frame. It is subclassed, and the subclass is passed on as `executor_class`. The same module also holds `build_memory`.

The tool contracts themselves are listed in a fixed order in `tools/registry.py`, separate from the handlers. The package's tests run with this command:

```bash
pytest merchant-agent/core/tests
```